A developer at a bike-rental network needs to manage his Anthropic organization's webhooks from a terminal. He prefers a short-lived login to holding an Admin API key, but his present `org:admin` token is tied to a non-default workspace and gets refused at `/v1/organizations/webhooks`.

An `org:admin` OAuth token bound to no workspace is accepted on those Admin API endpoints. Getting one from the `ant` CLI takes three things: a new profile, `--scope "org:admin"` with no other scope, and the explicit base URL.

```bash
ant auth login --profile webhooks-admin --scope "org:admin" --base-url https://api.anthropic.com
unset ANTHROPIC_BASE_URL ANTHROPIC_API_KEY
export ANTHROPIC_AUTH_TOKEN=$(ant auth print-credentials --profile webhooks-admin --access-token)
```

Here `webhooks-admin` is a profile name he has not used before. Unsetting `ANTHROPIC_BASE_URL` keeps the token away from any proxy named there, and unsetting the API key lets the token be used. On a 401, he runs the export again.